The `ip-clause-review` skill in Anthropic's claude-for-legal `ip-legal` plugin asks whether an assignment can convey AI-generated content. It says that *Thaler v. Perlmutter* and the Copyright Office's 2023 AI registration guidance suggest AI-generated works without any human authorship may not be copyrightable, while cautioning that the boundaries remain unclear and the area is evolving. If a contractor uses AI for substantial portions of the deliverables, the skill treats the copyright status of those portions as uncertain, and it notes that an assignment clause can only convey rights that exist.